Tomás is a designer preparing a slide for his leadership team. He has a survey result and a stack of interview notes about the same problem, and he wonders whether to show them separately.

The synthesize-research skill in Anthropic's product-management plugin recommends presenting them together as combined evidence: a quantitative figure paired with its qualitative explanation. The skill gives this pattern as an example:

"47% of surveyed users report difficulty with X (survey), and interviews reveal this is because Y (qualitative finding)."

The pairing reflects how the skill divides the work between methods. Surveys reveal how much and how many, while interviews reveal what is happening and why. Tomás replaces the example's percentage, X and Y with his own survey figure, the problem users reported and the cause his interviews uncovered, labeling which method supplied each half.